Claude Opus 4.6 found vulnerabilities for which Mozilla shipped fixes in March 2026. Anthropic describes Claude Opus 4.6 as the model that found hundreds of bugs in open source software that had survived decades of human review. The Mozilla fixes appear on Anthropic's cybersecurity solutions page under the heading "Tipping the scales to defenders."